**My understanding is that an Asana agent's access is capped by the permissions of whoever triggers it. Have I got that right?**

That matches what Asana says. As reported in Anthropic's article "Agents you can coach: how Asana builds human-agent teams with Claude," Asana's AI agents are subject to explicit access controls, just as human users are. They carry one more safeguard on top: Asana says an agent's effective access is bounded by the permissions of the person who triggers it. The arrangement allows agents broad access to public content while minimizing the risk that someone reaches information the agent learned in a private context.